**A teammate told me our Zoom App can be open in the main Zoom window and in a meeting at once. Is that so, and can the two copies talk?**

Your teammate is right. Two instances of a Zoom App can run simultaneously: one in the main client and one in a meeting. The Zoom Apps SDK syncs them through `connect()` together with `postMessage()`. The zoom-apps-sdk skill in the Zoom plugin (anthropics/knowledge-work-plugins) gives the pattern of doing pre-meeting setup in the main client and then using it in the meeting. It covers instance messaging in `examples/app-communication.md` and multi-instance behavior in `concepts/running-contexts.md`.